# Which record answers your question? A guide for Claude Desktop on Claude for Government

Several records exist for Claude Desktop on Claude for Government, and each holds different information in a different place.

| You want to know | Look at | Where it is |
|---|---|---|
| What a user typed, what Claude answered, what tools received and returned, and which permission decisions were made in Chat or Cowork | The local audit log | The user's disk |
| Which identity or configuration events occurred | The Compliance API | Server-side |
| What Claude Desktop exported as telemetry | The OpenTelemetry export | Your agency's collector |

**Choose the local audit log** for Chat and Cowork detail on a specific machine. Both session types write it, and the app does not transmit it off the device.

**Choose the Compliance API** for identity and configuration history. Tool calls and conversation content never appear in it.

**Choose the OpenTelemetry export** when you want data gathered in a system you run. An administrator turns it on by setting **Telemetry endpoint** on the Config page, and that endpoint is the sole recipient. To include prompt, response, or tool content, select categories in **Telemetry content capture**, which starts with nothing selected. Anthropic never receives the captured content.

One more record serves Anthropic's update planning. The Claude for Government service notes each user's app version, operating system, and installer type, and logs counts per organization so Anthropic can tell which organizations an update could affect. For configuration profile settings that the app reports, it counts the setting names and not their values.